AWS SigV4 signing authenticates the Claude Platform on AWS example for Archive a Credential, the beta endpoint that archives a credential stored in a vault. In curl it takes three options. `--aws-sigv4` names the region and `aws-external-anthropic`, `--user` supplies the access key ID and secret access key separated by a colon, and the `x-amz-security-token` header carries the session token.

```bash
--aws-sigv4 "aws:amz:$AWS_REGION:aws-external-anthropic" \
--user "$AWS_ACCESS_KEY_ID:$AWS_SECRET_ACCESS_KEY" \
-H "x-amz-security-token: $AWS_SESSION_TOKEN" \
```